**Q: Curious about the history: sending someone to a browser feels very different from showing a form. Why did MCP put both under elicitation?**

The authors of MCP proposal SEP-1036 (created 2025-07-22) did first consider a separate mechanism for out-of-band interactions. After discussions with the MCP maintainers, they extended the existing elicitation specification instead, for three reasons. Both mechanisms serve the same fundamental purpose of gathering information from users. Two similar but separate mechanisms for one purpose would be confusing and error-prone. And the `mode` parameter cleanly separates the two patterns: `"form"` for in-band structured data and `"url"` for directing the user to an external URL. SEP-1036 is Final and preserved as a historical record, so it does not reflect changes made to the protocol after finalization.